Anyone who wants to define tools, resources and prompts with MCP (the Model Context Protocol) can follow a set of Claude Academy lessons on each one. The client side is taught too: a lesson on MCP clients, one on implementing a client, one on accessing resources and one on prompts in the client. The server inspector has its own lesson as well. This material is the module titled "Model Context Protocol" in the course "Building with the Claude API".